A skeptical infrastructure reviewer accepts that a tool has proved a sandbox's network rules on paper. She wants evidence that the running gateway actually behaves the way the proof says.

The `openshell-policy/` demo in Anthropic's `claude-quickstarts` repository has an optional target for this, and it needs no API access:

```
make enforce-check
```

It creates one throwaway OpenShell sandbox, sends four requests, and checks the gateway's own log for the four decisions that a proof predicts. A missing decision has two possible causes. Either the gateway is not enforcing what the prover proved, or egress from this host intercepts TLS so that no request-level decision is logged. To separate them, she retries with `CHECK_URL=http://...` pointing at a plain-HTTP host. If the check still fails, proofs should not be trusted on that OpenShell version.